A command-line utility for cataloguing telescope images is written in Go and takes a flag naming which agent ability to adjust. Its author needs a `switch` covering every possibility and wants the complete set of cases.

In the Go SDK for Claude Managed Agents, each `configs` entry of `agent_toolset_20260401` is a `BetaManagedAgentsAgentToolConfigParamsUnion`. The union has eight arms, one per built-in tool: `OfBash`, `OfRead`, `OfWrite`, `OfEdit`, `OfGlob`, `OfGrep`, `OfWebFetch` and `OfWebSearch`. An entry is made by pointing the relevant arm at that tool's own params type, with the tool's settings in place of the dots:

```go
BetaManagedAgentsAgentToolConfigParamsUnion{
    OfWebFetch: &anthropic.BetaManagedAgentsWebFetchToolConfigParams{...},
}
```

His `switch` maps the flag value `web_fetch` to `OfWebFetch`, `bash` to `OfBash`, and so on. Go code from an SDK where all tools shared one config type has to move to this form.